**How to run a turn with `MerchantAgent`**

These steps use `merchant_agent_runtime`, the Messages API turn loop for the merchant agent in Anthropic's `commerce-agents` repository.

1. Provide credentials. The default client reads `ANTHROPIC_API_KEY` (or a token and base URL) from the environment. The package's tests need none, because `pytest merchant-agent/runtime-messages-api/tests` scripts the model with `commerce_common.testing.FakeClient`.

2. Construct the agent. `backend` is your `MerchantBackend`. The `memory_store` argument, a `commerce_common.memory.MemoryStore`, is optional, and so is `client`.

3. Keep one `MerchantSessionState` per session, since it holds provenance and approval marks. Build a `MerchantSessionContext`, whose `operator` is stamped on the changes the session stages.

4. Stream the turn, then update memory after the reply. Extraction runs on `memory_model`.

```python
from pathlib import Path

from commerce_common.streaming import to_sse
from merchant_agent import MerchantAgentConfig, MerchantSessionContext, MerchantSessionState
from merchant_agent_runtime import MerchantAgent

agent = MerchantAgent(
    backend=your_backend,
    skills_dir=Path("merchant-agent/skills"),
    config=MerchantAgentConfig(brand_name="Your Store"),
    memory_store=your_store,   # optional
    client=your_client,        # optional
)

state = MerchantSessionState()
session = MerchantSessionContext(session_id=sid, merchant_id=mid, operator=who)
async for event in agent.stream_turn(messages, session, state):
    send(to_sse(event))
await agent.update_memory(messages, session)
```

5. Store the conversation. `messages` is the conversation so far, and it must end with the operator's message. The turn appends its context (store context, memory facts, clock) as a system message, followed by its assistant messages and tool results. All of this happens in place and nothing earlier is edited, so you save the list as it stands. A model before 5.5 follows a different loop, which `docs/deployment.md` compares under "Earlier models".